**Q: I've been trying to buy a Claude gift subscription and can't get anywhere. Is something wrong with my account settings? What do I need to change?**

Nothing is wrong with your account, and there is nothing for you to fix. Purchasing Claude gift subscriptions is currently unavailable for all accounts, not only yours. Because the restriction applies to everyone, trying from a different account won't get you a different result. Anthropic doesn't yet have a date to share for when buying gifts will be possible again.